`initialize(with: item)` is called conditionally in the Zoom plugin's Contact Center iOS patterns. The chat, video and scheduled callback examples all place it inside a check that the service's `status == .initial`, and all set the service's delegate before that check. Here `item` is the `ZoomCCItem` that describes the channel. The video version reads:

```swift
let item = ZoomCCItem()
item.sdkType = .video
item.entryId = videoEntryId

let video = ZoomCCInterface.sharedInstance().videoService()
video.videoDelegate = self
if video.status == .initial {
    video.initialize(with: item)
}
```